# Case study: one nightly job, three credentials

A Claude Console organization changed how its nightly batch job authenticates twice, and followed each change in the beta Usage and Cost Analytics API with `group_by[]=actor&group_by[]=api_key_id`. `actor` is the identity that a request is attributed to, and it comes back as an object whose `type` states the kind of identity.

| Stage | `actor` | `api_key_id` |
|---|---|---|
| Legacy workspace key | The key itself | The key's ID |
| Service account key | The linked service account | The key's ID |
| Workload Identity Federation token | The service account the token acts as | `null` |

In the first stage, `actor_ids[]=apikey_...` found the job, since a workspace key has no linked identity. That filter matches only requests attributed to the key, so it stopped working with the service account key. The team switched to `api_key_ids[]`, which matches whatever a key authenticated. Personal keys need the same filter, because they are attributed to their user.

In the third stage there was no key to name. An empty entry brings keyless usage into the filter:

```text
api_key_ids[]=apikey_01Rj2N8SVvo6BePZj99NhmiT&api_key_ids[]=
```

The empty entry returned more than the job. Requests from the Claude Console, Claude Code usage after a sign-in without an API key, and some Claude Managed Agents usage also have a `null` key ID. One row named a `svac_...` account that nobody had created. It was the Anthropic-managed service account that receives token usage from some Managed Agents sessions, and it is not listed among the organization's own service accounts.

Grouping by `actor` separated these sources. The team treated `actor: null` as its own category: usage that cannot be attributed to any identity.